**What do I give up by enabling `eager_input_streaming`?**

*It sounds like a free win for our Python service on the Claude API. Any catch?*

You lose server-side validation. Once a tool has `eager_input_streaming` on, its input streams as it is generated and the server stops checking it, so your client takes over that job. The Python SDK's parser is tolerant, which creates two cases to handle:

- **Truncated input.** The parser returns a partial object. Detect this by checking for `stop_reason == "max_tokens"` on the final message.
- **Malformed JSON.** The parser can return an object that was silently cut short. Catch this by validating the parsed input before you run the tool.

JSON that the SDK cannot parse at all is a third case, and it raises `ValueError` from the stream iterator.